A developer heading into a long meeting can leave latency work on a Claude API application running. Naming a dollar amount grants consent for billed runs up to that amount, and naming a duration sets a time limit too. With no one available for questions, assumptions are recorded in the report instead of being confirmed. A request such as "find what you can, I'm out for two hours, keep it under fifty dollars" starts this unattended use of `/claude-api latency-optimize`.